**Resource kinds handled by `ant apply`**

`ant apply`, the file-sync command of Anthropic's `ant` CLI (2.18.0 or later), is the recommended flow for six kinds of Managed Agents resources: agents, environments, skills, memory stores, vaults and deployments. Every resource gets its own file in the repo. Skills are the exception, since each skill is a directory. The usual folders carry the names of the kinds:

```
agents/summarizer.md
environments/cloud.yaml
skills/pr-summary/SKILL.md
memory_stores/notes.yaml
vaults/team.yaml
deployments/nightly.md
```